A project moving to Claude Sonnet 5.6 or Claude Sonnet 5.5 comes out of migration with retry code for requests that were refused. So does a project whose target is Claude Opus 5, 5.5 or 5.6, or Claude Fable 5, 5.1 or 5.2. The added code relies on the SDK middleware, a fallback credit, or server-side fallback, which is typically written `fallbacks: "default"`. The `claude-api` Agent Skill writes it as part of `/claude-api migrate`.